**Who Anthropic's government request policy covers**

Anthropic's policy for handling governmental requests for information applies to two groups: its customers and the end users of its services. For either group, Anthropic declines to disclose information to a government except in accordance with valid legal process, or in an emergency that it believes may result in imminent physical harm or death and that disclosure without delay may avert.